**Posting a bare message object to a Managed Agents session: is that the right shape?**

*I built `{"type": "user.message", ...}` and planned to send it as the whole request body. A teammate says something is missing.*

Your teammate is right. In Claude Managed Agents (beta, header `anthropic-beta: managed-agents-2026-04-01`), the SendEvents body is an object with an `events` array, and each event goes inside that array, even when you send only one. The user message itself has `type: "user.message"` and a `content` array of blocks such as text:

```json
{
  "events": [
    {
      "type": "user.message",
      "content": [{ "type": "text", "text": "Summarize the open pull requests" }]
    }
  ]
}
```

The Python and TypeScript SDKs expose this call as `client.beta.sessions.events.send`, and the Go SDK as `client.Beta.Sessions.Events.Send`. The SDKs add the beta header for you.